**What becomes active as soon as an import finishes**

After moving to a new device, a user of Claude Desktop on third-party (3P) may see Claude draw on what it remembered on the old one, even during runs of scheduled tasks. The cause is imported memory, which is used at once after the user confirms ownership of the export file from the other device. App preferences arrive the same way, though only for options not yet set on the new device. Memory that was paused travels inside the file, yet the import skips it.